A production stop that shows up in both the historian and the MES (manufacturing execution system) export is the usual anchor for confirming that plant timestamps agree. That confirmation, on at least one event seen by two systems, is step three of four. Before it, all records are converted to a single zone-aware timeline whose zone is named in the output, and each system's known offset from the `onboarding` self-check is applied. After it, the residual uncertainty is stated. The procedure belongs to the `root-cause-capa` skill of Claude for Manufacturing.